# Code review: a localized web search tool definition

A pull request added this definition of Claude's web search tool to a Messages API request:

```json
{
  "type": "web_search_20250305",
  "name": "web_search",
  "allowed_domains": ["https://example.com"],
  "blocked_domains": ["untrustedsource.com"],
  "user_location": {
    "type": "exact",
    "country": "United States",
    "timezone": "Pacific"
  }
}
```

**Structure: approved.** The versioned `type` and the name `web_search` are right. The domain lists and `user_location` are optional, as is `max_uses`, which would cap the searches in a turn.

**Both domain lists: blocking.** An allowlist limits results to the named domains, and a blocklist keeps the named domains out. The API answers a request containing both with a 400 error. Keep one.

**Scheme in the entry.** Drop `https://`. Entries are plain domains and may include a path, as in `example.com/blog`.

**Location type.** The only valid `type` inside `user_location` is `approximate`. At least one of `city`, `region`, `country` or `timezone` has to accompany it, which this draft satisfies.

**Country and time zone formats.** `country` must be an ISO 3166-1 alpha-2 code of two letters, and an unsupported code triggers a 400. `timezone` expects an IANA ID.

Suggested revision:

```json
{
  "type": "web_search_20250305",
  "name": "web_search",
  "max_uses": 5,
  "allowed_domains": ["example.com"],
  "user_location": {
    "type": "approximate",
    "country": "US",
    "timezone": "America/Los_Angeles"
  }
}
```

**Follow-up.** If this feature later moves to Claude Managed Agents, the domain list and `user_location` belong on the `web_search` entry of the agent toolset.